Every placeholder in a clinic's practice profile should be something the supervising attorney chose to skip, not a question that scrolled past. To ensure that, Claude is instructed to say: "Before I write your practice profile, here's what's still open: [list]. Want to fill any of these now, or leave them as placeholders?" The list might include unset supervision-flag triggers, a missing handbook, open ethical preconditions or practice areas lacking templates. This no-silent-gaps rule appears in the cold-start-interview skill of the legal-clinic plugin in Anthropic's claude-for-legal GitHub repository.